`DeleteEnvironment` and `ArchiveEnvironment` are distinct AWS IAM actions on Claude Platform on AWS. `DeleteEnvironment` authorizes `DELETE /v1/environments/{id}`, and `ArchiveEnvironment` authorizes `POST /v1/environments/{id}/archive`. A deny on `aws-external-anthropic:Delete*` matches the first but not the second, so archiving stays allowed. To block every write route under `/v1/environments`, deny both, and add `CreateEnvironment` (`POST /v1/environments`), `UpdateEnvironment` (`POST /v1/environments/{id}`) and `ProcessEnvironmentWork`.